**Separation of concerns in the email agent demo's UI state design**

Separation of concerns is the first benefit named in the UI State and Components Specification, a design for the TypeScript email agent demo in the `anthropics/claude-agent-sdk-demos` repository. It means that state management is independent of presentation. Actions and listeners, the parts of the agent that update data, manipulate UI state: persistent, structured data such as expenses, packages or tasks. Components, which are React components shown in the chat interface, render that state. Data and display are therefore handled by different parts of the system.